**Test plan: beta headers on Managed Agents memory store requests**

*Scope.* Our service stores agent memory through Claude Managed Agents and sets beta headers explicitly. A beta header opens an experimental feature or new model capability before it joins the standard API. Memory stores, which keep an agent's information across sessions, are in beta and require one. The plan checks that each outgoing store request names the right value.

*Expected values (Python fixture).*

```python
EXPECTED_STORE_BETA = {
    "Claude API": "agent-memory-2026-07-22",
    "Claude Platform on AWS": "agent-memory-2026-07-22",
    "Claude Models on Google Cloud (Anthropic managed)": "agent-memory-2026-07-22",
    "Amazon Bedrock": "managed-agents-2026-04-01",
}
```

*Case 1: no doubled header.* For the first three platforms in the fixture, assert that a store call never includes `managed-agents-2026-04-01` next to `agent-memory-2026-07-22`. That pair is rejected with a 400 error on each of them. The fix for a failure is to replace the first value with the second on store calls, not to append.

*Case 2: the Bedrock exception.* Assert that Amazon Bedrock store requests send `managed-agents-2026-04-01` and omit `agent-memory-2026-07-22`. No other supported platform uses `managed-agents-2026-04-01` for store requests.

*Case 3: session endpoints are untouched.* Session endpoints, including the call that attaches a store to a session, use `managed-agents-2026-04-01`. Assert that the replacement in Case 1 doesn't reach them.

*Precondition.* The Amazon Bedrock test account must have memory stores set up first, which is done by following AWS's documentation.